**Turning summarizing off once the summary exists**

A language tutoring app keeps each lesson on a Claude API message thread, a stored, append-only conversation. When a lesson grew long, threshold compaction (beta) produced a `compaction` block holding a summary. The developer reasoned that the job was done, removed `context_management`, and created the new thread with just the block. The API answered with a 400 error.

On a thread that uses threshold compaction, every request containing a `compaction` block has to send the `compact_20260112` edit as well. Threads accept the edit only with `pause_after_compaction` set to `true` and no `instructions`. The corrected create request body, sent with the `message-threads-2026-08-12` and `compact-2026-01-12` beta headers:

```json
{
  "model": "claude-opus-5-6",
  "max_tokens": 16000,
  "system": "You are a Spanish tutor.",
  "thread": { "type": "create" },
  "context_management": {
    "edits": [{ "type": "compact_20260112", "pause_after_compaction": true }]
  },
  "messages": [
    {
      "role": "assistant",
      "content": [
        { "type": "compaction", "content": "Summary of the lesson so far: ..." }
      ]
    }
  ]
}
```